An administrator checking on Tuesday how many Claude Cowork sessions ran on Monday will find that day's figures ready, because the data refreshes once a day and the previous day becomes available on the next. The same view places Cowork next to Chat and Claude Code and also covers active users. That view is the admin dashboard, the org analytics in claude.ai.